Nothing adds up for the maker of a landscaping-quote writer. A brand-new client, a tree-care firm, is refused because its organization is supposedly connected already, yet the firm has never finished setup. The approver is an outside office manager who also works for a lawn company that uses the same app.

In linked billing on Claude Platform OAuth (beta), this error is `user_profile_already_linked`, with `error_description` starting `This organization already has an active connection`. The first check is the User profiles page, platform.claude.com/customers/user-profiles. When none of the tree-care firm's user profiles shows as **Linked**, the person might have selected a Claude organization belonging to another of the developer's customers, such as the lawn company.

The developer sends the office manager to approve again and asks her to check which organization she selects this time.